**Anthropic Directory rules for tool descriptions**

The `build-mcp-server` skill's tool-design reference (in the `mcp-server-dev` plugin) gives two pass/fail rules on the descriptions of tools in an MCP server submitted to the Anthropic Directory. First, a description must not instruct Claude how to behave. The examples given are "always do X", "you must call Y first", overriding system instructions and promoting products, and such text is treated as prompt injection at review. Second, a tool that accepts freeform API endpoints or params must reference the target API's documentation in its description.